Priya maintains an open-source date-parsing library on her own. Small bug reports pile up in her GitHub issues, and each one costs her an evening of cloning, branching and pushing a three-line fix. She wants that work to happen on GitHub itself, without opening her laptop for every ticket.

Claude Code GitHub Actions fits her need. It is a GitHub Action named `claude-code-action`, published at github.com/anthropics/claude-code-action, that runs Claude Code inside a repository's workflows. Priya configures it with workflow files kept in her repository. Once those files are in place, she can use the action to turn issues into pull requests, to fix a bug from a comment, or to automate recurring tasks. Setting it up requires admin access to the repository, which she has as its owner.